**Q: Skimming the Bloomberg Law plugin's tools for Claude, it looks like every "execute" tool has a "preview" twin. Did I read that correctly?**

You did. The tool list for the Bloomberg Law plugin in the Claude marketplace has four tools named with `execute` and four named with `preview`, and their names match up in four pairs. The pairs concern alert creation, filing requests, track creation, and docket updates. Alerts and tracks are the features that the plugin offers for monitoring matters.

```
BLAW__docket_preview_alert_creation
BLAW__docket_execute_alert_creation

BLAW__docket_preview_filing_request
BLAW__docket_execute_filing_request

BLAW__docket_preview_track_creation
BLAW__docket_execute_track_creation

BLAW__docket_preview_update_dockets
BLAW__docket_execute_update_dockets
```